**Our history serializer sometimes reorders content and occasionally drops a block from the middle. Would that count as breaking preserved thinking, or is it only edits that matter?**

It counts. Models with preserved thinking, for example Claude Sonnet 5.6 and Claude Fable 5.1, run a prefix check on requests that return thinking blocks, and there are two ways to fail it. One is editing: changing `system`, `tools`, or an earlier message after Claude produced a block. The other involves the blocks themselves: a thinking block that sits between other thinking blocks and gets left out or moved also fails the check. So a serializer that shuffles or loses a middle thinking block can fail a request even when the system prompt, tool definitions, and message text are all unchanged.